Removing a user from an organization doesn't lower the organization's Claude Desktop usage totals. Suppose a member reported sessions and tokens during the chosen period and was later removed: those counts are still included in the totals, and they appear with no name or email attached. An administrator who notices counts lacking a name and email may be looking at a removed user's activity. This is how the **Desktop usage** page of the Enterprise Admin Console treats removed users.